The code execution tool's API support section lists the models to choose from for a Claude Messages API request that uses Agent Skills. Agent Skills, which are folders of instructions, scripts, and resources, require the code execution tool and run in its environment. That dependency is the reason the `model` value for such a request should be one that appears in the tool's list.